**`matcher`: the usual cause when a listed Claude Code hook doesn't fire**

The `matcher` field holds the tool names that a Claude Code hook applies to, and it is the usual cause when a hook appears in `/hooks` but never fires. A misspelled tool name yields a matcher that matches nothing, so the hook fails silently. Matching is also case-sensitive: tool names are capitalized, as in `Bash`, `Edit`, `Write`, and `Read`, and a lowercase `"bash"` keeps the hook from firing.